Appending a `role: "system"` message mid-conversation works with two Claude Mythos versions on Amazon Bedrock (bedrock-runtime), 5.2 and 5.1, while Claude Mythos 5 is not listed. The other covered models are Claude Fable 5.2, 5.1 and 5; Claude Opus 5.6, 5.5, 5 and 4.8; Claude Sonnet 5.6 and 5.5; and Claude Haiku 5.5. Together they form the bedrock-runtime model set for mid-conversation system messages in the Messages API, reachable by InvokeModel and not by Converse.